**Preventing new personal Claude accounts on work addresses**

An organization may want staff to stop opening new personal Claude accounts with their work email and to join the account that it governs instead, whether through an invitation, an invite link or organization discovery. Both Team and Enterprise plans support this with two steps. The first is verifying the organization's email domain. The second is switching on the setting named Restrict organization creation, after which a work address can't be used to create a new personal account.